**Should I rebuild my bucket if the setup check never actually ran?**

First time doing this. I connected an S3 bucket in the Claude Console for Enterprise Frontier Safeguards and clicked **Test setup**, and the message was that Anthropic couldn't run the test. I'm tempted to delete everything and begin again.

**Answer:** Try again first. **Test setup** is the check in the **Connect storage** dialog for EFS (beta) customer-owned storage. When it reports that Anthropic couldn't run the test, wait a few minutes and run it once more. If you've closed the dialog, click **Finish setup** in **Storage destinations**, then **Test setup**. A message that keeps coming back is something to tell your Anthropic account team about.